An IT technician at a machine shop wonders how Claude decides what to say about each piece of software his plant uses, and whether it goes straight to a web search.

In the Claude for Manufacturing plugin, the connector options step of the `onboarding` skill follows a fixed order for each system and stops at the first rung that answers. First comes the plugin's registry of known systems. If the registry has no row for the system, the second rung is a search for an MCP server published by the vendor. If there is no MCP, the third rung gives the registry's access tier for that kind of system. A system whose registry row lists a vendor-published MCP is therefore answered at the first rung, and the search is reserved for systems without a row.